**Changing how Claude writes in Code sessions**

Aiko, a junior developer, starts every Code session in Claude Desktop by typing the same paragraph about how she wants replies written. She would prefer to describe it once and reuse it.

Claude Code output styles suit this. Claude Desktop v1.44121.1 (2026-09-02) added them to Code, with several entry points. The session menu gained an "Output style" submenu for viewing and switching styles, and a command does the same job:

```
/output-style
```

A "New style…" option drafts a custom style from a plain-language description, so Aiko can write what she wants in ordinary sentences and get a draft back. To stop selecting it each time, she uses the default style setting that the release added in Settings › Claude Code.